An engineering manager has watched several agent prototypes impress in a meeting and then wander off course once the instructions ran to several pages. She asks what teams in production have seen. Brendon Geils, CEO of Athena Intelligence, addressed this in Anthropic's case study on the company, whose autonomous workflows then ran largely on Claude Sonnet 4.5, with Opus 4.6 for harder problems. "Claude reliably executes complex, detailed, multi-page instructions where other models drift or generate false information," he said. "This is the difference between an AI that demos well and one that operates in production." The Athena team added that Claude kept consistent quality across workflows with dozens of decision points and hundreds of pages of context, while competitors degraded as complexity increased. These are Athena's own observations.